Four hosts under the hireotto.com domain each serve one connector. The address ga4.hireotto.com is where Hireotto Ga4 connects, googleads.hireotto.com serves Hireotto Google Ads, linkedinads.hireotto.com serves Hireotto Linkedin Ads, and tagmanager.hireotto.com serves Hireotto Tag Manager. All four connectors come included in the Claude marketplace plugin HireOtto Marketing Skills.